**Q: My teammate insists on typing out the whole path when removing `data/` for our compromised MCP tunnel. We use Docker Compose on Claude Enterprise. Is that overkill?**

Your teammate has it right. On Docker Compose, deleting a compromised tunnel's stored credentials means deleting the install's `data/` directory, and naming it by its full path protects other directories that are also called `data`:

```bash
sudo rm -r /path/to/mcp-tunnel/data
```

Replace the path with that of the compromised install's own deployment directory. The directory can hold the private key of your certificate authority (CA) or server certificate, and removing it keeps a new install from using the CA again. If your security team needs evidence, put one copy in encrypted offline storage before running the command.